**Knowing the prompt size before a museum tour continues**

A museum's audio-guide app wants to measure each prompt before sending it to the Claude Messages API. It uses an async tool to fetch conservation records, a call that can keep running while the visitor asks other questions. The developer currently totals the visible message text and wonders whether that figure can be trusted.

Token counting on Claude Platform supports async tools and follows the same rules as a Messages request. Its count covers items that a tally of visible text can miss:

- the wait tool, which Claude calls to wait on a running call
- the text that the API adds to results
- any call that Claude still receives after a compaction summary

The app sends its conversation and tools to token counting, built by the Messages rules, and uses that number.